An event-planning assistant written in Go drafts vendor emails with Claude Fable 5.2 (`claude-fable-5-2`). Now and then a request is declined on policy grounds, and the planner gets no draft at all. The developer had assumed that another model would take over automatically.

That only happens once refusal fallbacks are configured. Fallbacks are opt-in: without them, a refused request simply stops. For `claude-fable-5-2` code, the recommendation is to opt in by default.

The Claude Go SDK offers two ways:

- **Server-side:** the `Fallbacks` parameter plus the `anthropic.AnthropicBetaServerSideFallback2026_07_01` beta on `client.Beta.Messages.New`. It is documented only for the Claude API and Claude Models on Google Cloud (Anthropic managed).
- **Client-side:** everywhere else, register `option.WithMiddleware(betafallback.BetaRefusalFallbackMiddleware(...))` from `lib/betafallback`. With a `bedrock.With...` or `vertex.With...` option, pass it to `anthropic.NewClient` before that option; after it, or on a single call, it silently does nothing.